`SessionSummaryEntry` is the Claude Agent SDK type that a `SessionStore` returns from `listSessionSummaries`. It has three fields. `sessionId` (Python `session_id`) identifies the session. `mtime` is the storage write time of the summary sidecar, and it must share a clock source with the `mtime` values that `listSessions` returns. `data` is opaque state owned by the SDK, which the adapter persists verbatim and does not interpret. The TypeScript definition is:

```typescript
type SessionSummaryEntry = {
  sessionId: string;
  mtime: number;
  data: Record<string, unknown>;
};
```